Two months of invoices differ sharply, and a finance analyst at a retailer asks why, since headcount has not changed. The answer is that Claude on Google Cloud has consumption-based pricing, so the bill reflects how much developers use Claude. For Claude Code, the bill is a product of two things: how many tokens the tasks consume and which models handle them. Token consumption scales with task complexity and conversation length, so a month of harder tasks or longer conversations uses more tokens. Each model also has its own price per token, which makes matching the model to the task a major cost control. To explain the difference between the invoices, the analyst can ask how many tokens were used in each month and which models processed them.